# Five mistaken beliefs about Claude Tag inheritance

The Claude Tag API (beta, Claude Enterprise organizations only) manages six settings for Slack channels and workspaces. These assumptions about them cause bugs.

**"The API can change my organization's Slack defaults."** It can't. The Slack defaults are the broadest level of settings, and an organization owner edits them in claude.ai, mostly on the **Slack** page of the Claude Tag admin settings.

**"Once a channel overrides something, it stops inheriting."** Inheritance is worked out separately for each setting. A channel that sets `enabled` to `true` inside a workspace that turns Claude off still picks up that workspace's `model`.

**"The closest value always wins."** That holds for four settings: `enabled`, `model`, `environment_id` and `guest_policy`. The remaining two behave differently. `reply_mode` comes only from the channel itself, and `instructions` are combined across levels.

**"Channel instructions replace the workspace's."** They are added to them. The text from every level is joined with the broadest first and a blank line between levels. Claude reads the combined standing guidance in every session, so a channel's text can't remove what a broader level says.

**"Dropping a field from my update resets it."** A setting that you leave out of the `settings` object keeps its stored value. To clear it so that the channel or workspace inherits again, send `null`:

```json
{
  "settings": {
    "model": null
  }
}
```

This body clears the stored model and touches nothing else. Blank `instructions` also clear the instructions. Two cases don't follow the general `null` rule and have rules of their own: `reply_mode` and a restricted runner pool.